**`--continue` and `--resume` speed improvements**

`--continue` and `--resume`, the Claude Code flags for returning to an earlier conversation, were both improved in version 2.1.268 (September 10, 2026). The conversation appeared immediately instead of waiting for SessionStart hooks, and the first message no longer re-read the whole transcript.

```
claude --continue
claude --resume
```